**When a shell scan stops because auto mode is unavailable**

A vulnerability scan launched from the shell halts when Claude Code's auto mode can't be used, since the scan depends on that mode. One cause is solvable on the command line: a model without auto mode support can be swapped for a supporting one through the `--model` flag. Every other cause is handled by scanning inside a Claude Code session instead. This behavior belongs to the `claude-security` command in the Claude Security plugin.